**Agent-based hooks in Claude Code**

A hook in Claude Code is a handler that runs automatically at a specific point in a session, such as before a tool call or when Claude tries to stop. A prompt-based hook makes one LLM call and gets back a decision. An agent-based hook, declared with `type: "agent"`, extends that idea with multi-turn tool access: it spawns a subagent that can read files, search code, and inspect the codebase before deciding whether a condition holds.

Agent hooks are experimental. Their behavior and configuration may change in future releases, so command hooks remain the preferred choice for production workflows.

Each firing follows the same sequence:

1. Claude Code starts a subagent and gives it the hook's prompt along with the hook's JSON input.
2. The subagent investigates with tools like Read, Grep, and Glob.
3. After up to 50 turns, it returns a structured `{ "ok": true/false }` decision.
4. Claude Code acts on that decision.

The decision has two shapes. A block looks like `{ "ok": false, "reason": "..." }`, and anything that should not be blocked is answered with `{ "ok": true }`. A block is treated the way Claude Code treats a prompt hook that has `continueOnBlock: true` on the same event. That prompt-hook option, on the events it applies to, feeds the reason back to Claude and continues instead of ending the turn. On `PreToolUse`, for instance, the tool call is denied and Claude receives the reason as the tool error so it can adjust.

Event coverage matches prompt-based hooks with one exception: agent hooks don't support `PermissionRequest`.